# Questions and answers about surprising Claude Code hook results

**My `Stop` hook exits 2, but Claude still ends its turn. Why?**
Check whether the hook prints JSON with `continue: false`. On events such as `Stop` and `SubagentStop`, that field outranks exit code 2. Remove it to keep Claude or the subagent working. `PreToolUse` is unaffected, as an exit-2 hook blocks the tool call either way.

**How can I tell a real block from a failed hook?**
After a block by exit code 2, Claude receives the script's stderr as the tool's error:

```text
PreToolUse:Bash hook error: [${CLAUDE_PROJECT_DIR}/.claude/hooks/no-rm.sh]: Blocked: rm commands are not allowed
```

A notice of the form `PreToolUse:<tool> hook failed`, with stderr beneath it, means the opposite: the call was not stopped. Turning on debug logging and rerunning the hook reveals a stderr message that was cut off.

**Why does my hook linger after launching a dev server?**
A hook that isn't async takes up to 10 seconds to finish after its process exits if the background program's stdout and stderr are not redirected. Launch it as `npm run dev > dev-server.log 2>&1 &`.

**How long may a hook run?**
Unless the `timeout` field says otherwise, prompt hooks get 30 seconds, agent hooks 60, and command, HTTP and MCP tool hooks 600. Some events have separate defaults. `SessionEnd` hooks share 1.5 seconds, `MessageDisplay` allows 10 seconds, and 30 seconds applies to `UserPromptSubmit`, `Interrupt`, `PreModelSwitch` and `PostModelSwitch`.